**How CLAFTS drafts customer email at Anthropic**

CLAFTS (Claude Drafts) is a Gmail application created by Jared Sires, who was then an Anthropic account executive with no coding experience. It calls the Claude API to write replies to customer emails, and the replies sit in his drafts folder until he reviews them. Anthropic described the tool in an article dated June 5, 2026.

The design answers a specific difficulty. According to the article, Anthropic ships product changes every 24 to 48 hours, and customers tend to ask about the newest details: batch API SLAs, prompt caching discounts, model pricing and SDK behavior. A good answer used to require searching Slack, Google Docs, internal knowledge bases and the developer documentation, then repeating the search on later days with slightly different facts.

CLAFTS consists of roughly 4,300 lines of code, almost all of it written by Claude Code. It gathers context from a shared Google Drive folder and other third-party tools. It also consults Anthropic's public documentation through web search, so once a product change appears in the documentation, the next draft picks it up. "I don't need to keep all of that in my head," Sires said.

Style took separate work. In Sires's experience with the Claude model behind CLAFTS, whose version the article does not name, out-of-the-box writing ran longer and leaned more on hedging phrases than his own. He reworked the system prompt, the standing instructions given to the model, until the drafts matched his writing. By his own estimate he has "probably gone through hundreds of iterations."